Marek, a property manager, has just started using Claude and so far has only asked it to reword a few emails to tenants. He senses there is more on offer, but he doesn't know where to begin or in what order to learn things. He doesn't write code and has no plan to.

"Claude 101" in Claude Academy is the fitting starting point, because it teaches using Claude for everyday work. The course begins with a first conversation and effective prompting, then moves on to projects, artifacts, skills and connected tools. It contains 13 lessons and 1 quiz and takes 2.5 hours. Marek can open academy.claude.com/all and look for "Claude 101". He should take care not to confuse it with "Claude Code 101" or "Claude Platform 101", which deal with codebases and API calls.